# Architecture decision record: threads for streamed chat replies (Anthropic Java SDK)

**Status:** accepted.

**Context.** Our chat backend consumes Claude API streams asynchronously in the simplest available way, by giving `subscribe()` a lambda that receives each chunk (`IO.println` is JDK 25 syntax):

```java
client.async().messages().createStreaming(params).subscribe(chunk -> {
    IO.println(chunk);
});
```

Left unconfigured, each client streams on a cached thread pool `Executor` dedicated to that client, and the thread that starts the call is not blocked. We want stream handlers on a pool that we size ourselves.

**Options.**

1. Keep the default pool.
2. Supply an executor on individual calls, as in `subscribe(chunk -> IO.println(chunk), executor)`.
3. Configure one executor for the entire client through `streamHandlerExecutor`.

**Decision.** We chose option 3, because all of our streams should be treated alike:

```java
AnthropicClient client = AnthropicOkHttpClient.builder()
    .fromEnv()
    .streamHandlerExecutor(Executors.newFixedThreadPool(4))
    .build();
```

**Constraint.** This four-thread pool is bounded, so it must never be passed to `completionExecutor` as well. The completion executor is the one that starts async requests and processes their responses, and the `completionExecutor` method is available in the latest version of the Java SDK. An async stream holds its `streamHandlerExecutor` thread until the stream ends. If the two settings shared a bounded pool, a few streams could occupy every thread and delay all other async calls.

**Follow-up.** The lambda form above does not handle errors or completion. A separate change will add an `AsyncStreamResponse.Handler` or a call to `onCompleteFuture()` for that purpose.